# Design note: work that continues while nobody is at Claude Desktop

Unattended work raises three separate questions, and Claude Desktop v2.7032.0 (2026-09-22) touched each of them.

**Do tools survive a closed app?** For Code tab SSH sessions on the new connection engine (the computer's own OpenSSH, default on macOS and Linux), they do. The release changed these sessions so that MCP servers defined in desktop settings run on the remote machine under Claude Code, and their tools stay usable after the app is closed. The session's MCP list reports when a server isn't installed on the host, or when the host has its own already.

**May Claude hold the computer awake?** In third-party (3P) deployments, where the organization manages the configuration, the release added a key for this:

```
keepAwakeEnabled: false
```

With that value Claude never keeps the machine awake, and the related switches vanish from Settings, the Scheduled page and the Code tab. The key governs only keeping the computer awake, and scheduled tasks themselves stay on.

**How long does a tool approval last?** A lasting approval lets a scheduled task use an MCP tool again without asking. The 3P key `mcpScheduledTaskApprovalLifetimeDays` caps the number of days that a scheduled task in Cowork or the Code tab may rely on such an approval before it asks again. The lasting option appears even when persistent tool approvals are turned off. To take it away entirely, an administrator sets:

```
mcpScheduledTaskApprovalLifetimeDays: 0
```